For a fantasy football bot written in Python, injury roundups need many web lookups, and some replies stop before the roundup is written. Those replies carry `stop_reason` `pause_turn`, which the Claude Messages API returns when the server-side loop running web search reaches its iteration limit. A second call with the Anthropic Python SDK lets Claude continue:

```python
client = anthropic.Anthropic()
tools = [{"type": "web_search_20250305", "name": "web_search"}]
question = {"role": "user", "content": "Round up this week's injury news"}

response = client.messages.create(
    model="claude-opus-5-6",
    max_tokens=4096,
    tools=tools,
    messages=[question],
)

if response.stop_reason == "pause_turn":
    continuation = client.messages.create(
        model="claude-opus-5-6",
        max_tokens=4096,
        tools=tools,
        messages=[question, {"role": "assistant", "content": response.content}],
    )
```

The second call repeats the original user message, passes `response.content` unchanged as the assistant message, reuses the same tools and adds no new user message. This pattern covers requests without Resumable Messages (beta) and sends no container ID; a response that includes a `container` needs its ID sent back as well.